Parallelization is a multi-LLM workflow that distributes independent subtasks across multiple LLMs so they are processed concurrently. The Claude Cookbook notebook "Basic workflows", which Anthropic published in December 2024, defines it this way and demonstrates it with a stakeholder impact analysis. The defining condition is independence: the subtasks do not rely on one another's results. The notebook's Python version is a sample for demonstrating the concept and is not meant for production.